Stacked area, stacked bar, 2-way color-coded heat map and horizontal bar are the chart types assigned to four particular visuals in an initiation report. In that order they go with revenue by product, revenue by geography, sensitivity of the discounted cash flow (DCF) valuation, and the valuation football field. These assignments appear under Chart Requirements in the Quality Control Checklist for Initiation Reports, which belongs to the initiating-coverage skill in Anthropic's anthropics/financial-services repository.